**Self-run workers are optional**

Self-run workers are an optional part of a self-hosted Claude Managed Agents deployment. A worker serves an environment and runs an agent's built-in tools, such as `bash`. Both standard ways of starting the server already supply this piece. The quickstart stack creates an environment named `compose-sandbox` and runs its workers, and the Kubernetes Helm charts do the same for an environment named `default`. If the supplied workers cover your needs, you can skip creating a separate environment and environment key with `cma-server-admin bootstrap`.